**Monitoring Claude activity in existing security tools**

A security team that wants to watch Claude activity can do so in the dashboards and workflows where it already tracks its other applications. This is possible because security and compliance vendors have built integrations on the Claude Compliance API, which carry Claude activity into their platforms. Two groups of customers can use that API: organizations on Claude Enterprise plans and Claude Platform customers.